A crossword-clue generator written in Python prints a log line for each Claude request and also measures how long the request takes. Its author wants the stopwatch to leave out the printing.

Two middleware functions in the Anthropic SDK handle this, with logging registered first and timing second. Middleware is code that runs before a request goes out and after its response returns.

```python
import time
from anthropic import Anthropic

def logging_middleware(request, call_next):
    print(f"-> {request.method} {request.url}")
    response = call_next(request)
    print(f"<- {response.status_code}")
    return response

def timing_middleware(request, call_next):
    start = time.perf_counter()
    response = call_next(request)
    print(time.perf_counter() - start)
    return response

client = Anthropic(middleware=[logging_middleware, timing_middleware])
```

The logging function wraps the timing function. Execution goes logging "before", timing "before", timing "after", logging "after", so both log lines fall outside the measured interval. The sequence repeats on every attempt, including the SDK's automatic retries.